Someone who wants Claude to handle control planes, spaces, realms, packages, or resource queries across a whole fleet on the Upbound Platform can find a plugin for that purpose in the Claude marketplace. Its listing summarizes the offering as "Skills for working with the Upbound Platform: control planes, spaces, realms, packages, and fleet-wide resource queries." The plugin is named Upbound.